During code review, a backend lead spots a pull request that comments out argument checking. The author explains that tools can now describe almost any shape, so checking seemed like more trouble than it was worth.

The lead should reject that change. Model Context Protocol (MCP) proposal SEP-2106 (Final, created 2026-01-06) allows the full JSON Schema 2020-12 vocabulary in tool definitions, and it also states that implementations MUST continue to validate all inputs and outputs against declared schemas. Arguments are checked against `inputSchema`, which still requires `type: "object"`, and results against `outputSchema`.

Validation is what handles type checking, value constraints and required fields. With a property declared as `{ "type": "integer", "minimum": 1, "maximum": 100 }`, it is the step that catches a value of 500. The richer vocabulary adds two areas needing care: network `$ref` values and expensive composition keywords.